**Q: Connector "timed out" in Claude for PowerPoint. Does the add-in have a time limit?**

It can come down to time: the error may mean the MCP server behind the connector took more than 15 seconds to answer. If your organization runs the Claude for M365 add-ins through a third-party platform (Amazon Bedrock, Google Cloud Vertex AI, Microsoft Foundry or an LLM gateway), have IT check how quickly that server responds.

Slowness isn't the only explanation, though. "Timed out" says that the browser gave the add-in no response, which also happens when the server's host or its authorization server's host is missing from the network allowlist, when CORS headers are missing, or when the connector's address uses `http` rather than `https`.